**Q: What can I actually do with the bang commands in Claude Tag? Quick rundown, please.**

Claude Tag's commands are exact `!` words sent right after `@Claude`, and each runs a fixed action:

- `!help` shows the command list.
- `!configure` gives you the link to a channel's settings page.
- `!restart` replaces a session that is stuck or carrying the wrong context.
- `!status` checks whether Claude is still working in a thread or channel.
- `!mute` and `!unmute` silence a thread or bring Claude back to it.
- `!fast` switches fast mode on or off.
- `!feedback` sends feedback.
- `!scheduled` lists a channel's routines.
- `!fork` forks a thread's conversation into a new thread, in the same channel or another one.

Availability can differ by workspace, so run `@Claude !help` to see which of these yours has.